**Which usage fields reveal real prompt caching behavior on the Claude API?**

Read `cache_read_input_tokens` and `cache_creation_input_tokens`. Together they show how prompt caching behaves in practice for the application, which the request code alone can't establish.

A cost profile pairs those numbers with a check of the code for existing `cache_control` breakpoints, the markers that set up caching in a request. The breakpoints show what the developers set up, and the two fields show what happens on real traffic. If the application already logs `response.usage` per request, a representative day of those logs turns the cache hit rate into a measurement at no API cost.